**Plug prompt of the tres-recon-gaps dashboard**

The Plug prompt is the one-line request that the "↳ Plug" button copies in the tres-recon-gaps dashboard, part of the TRES Finance plugin for Claude Code. It asks Claude to plug a reconciliation gap and is fully self-contained, so the user only pastes it into the Claude chat. Its template is:

```
Please plug the reconciliation gap for wallet "<name>" (<short-address>), asset <symbol> on <platform>. Direction: <INFLOW/OUTFLOW>, amount: <amount> (<$fiat>).
```